# From elements to gap list: the sequence of a civil chart for a goods claim

This outline traces, in order, what the claim-chart skill directs Claude to do with a breach of contract claim involving goods. The skill is part of the litigation-legal plugin in Anthropic's claude-for-legal GitHub repository.

**First, the elements are loaded.** In a U.C.C. Article 2 jurisdiction, which the skill defines as all 50 states except Louisiana, two lists are shown: the common-law breach elements and the U.C.C. breach elements. The latter cover conforming tender, acceptance / rejection / revocation, cure, cover and seller's remedies. The choice between the lists belongs to the user.

**Next, evidence is mapped.** Each element receives its supporting evidence with a pin cite, meaning an exact location such as `[Doe Dep. 42:15–43:7]` for deposition testimony or `[Smith Decl. ¶ 12]` for a declaration. Produced documents, admissions, exhibits, expert reports and discovery responses are cited the same way, and a statute or case serves for purely legal elements. Testimonial or documentary evidence appears as a verbatim quote and is never paraphrased. Contradicting evidence is cited too, as the vulnerability of that row.

**Then gaps are detected.** The skill names this step "the killer output" and calls the gap list the point of the chart. The list identifies elements with thin or no evidence.

**Last, the list is read by posture.** A plaintiff should close the gaps before the next motion, since they defeat plausibility under Iqbal/Twombly, a summary-judgment opposition or the trial case. A defendant gains summary-judgment and directed-verdict targets, as each element is the plaintiff's to prove. Ahead of discovery, the gaps rank the depositions, document requests and interrogatories that will move an element to `supported` or confirm `none`.

The skill warns that gap detection reaches no conclusion about the merits. It is "a map of where the case is light."